The string `2001:db8::1:443` looks like an address followed by port 443, yet it is also a valid IPv6 address as it stands. Anthropic Sandbox Runtime (srt) does not guess between the two readings and rejects an unbracketed multi-colon entry as ambiguous. The accepted form puts the address in brackets as RFC 3986 does, giving `[::1]` or, with a port, `[2001:db8::1]:443`. The rule governs IPv6 literals written in `network.allowedDomains`.